**Managing the IP allowlist, connectors and Claude Tag Bundles from TypeScript**

An administrator who wants to read the IP allowlist from TypeScript code, or swap it for a new one, gained SDK support for both actions on 2026-12-09. That date also brought endpoints for the repositories and plugins of a Claude Tag Bundle, along with Admin API coverage of Connectors, Connector Requests and Connector Request Blocks. The version to look for is 1.19.0 of the Anthropic TypeScript SDK.